**The Android Video SDK Skill in the Zoom Plugin**

Anthropic's knowledge-work-plugins repository on GitHub contains a partner-built Claude plugin for Zoom, intended for planning, building and debugging Zoom integrations. Among its platform skills is one devoted to the Zoom Video SDK on Android. The skill addresses apps that present a fully custom video session interface of their own. It is not aimed at apps that show the Zoom Meeting UI.

The skill's scope has two further parts. The first is state: a Video SDK app manages joining, leaving and the state of participants by way of Video SDK events. The events that an Android app ties to its UI state include a user joining, a user leaving, and changes to video, audio and share.

Media and data handling make up the second part. The skill covers six paths:

- camera
- microphone
- share
- chat
- command
- raw data, which is optional

The distinction between the Video SDK and the Meeting SDK also shows up in how a session is entered. An Android app joins a Video SDK session with a `sessionName` and a token. The skill warns that `meetingNumber` and `passWord` are Meeting SDK payload fields and should not be used in Video SDK flows.